**Anthropic's bots and anti-circumvention technologies**

Anthropic's web robots, ClaudeBot, Claude-User and Claude-SearchBot, respect anti-circumvention technologies on websites. CAPTCHAs are one example: Anthropic will not attempt to bypass CAPTCHAs for the sites it crawls. Respect for these technologies is among the principles by which Anthropic collects web data, together with transparent collection, crawling that is not intrusive or disruptive, and honoring directives in robots.txt.